Someone who wants Claude to work with their email, calendars, meetings and contacts can find a plugin for that purpose in the Claude marketplace. It links Claude to the inbox so that Claude can read, draft, triage and take action there. The connection is made to the Spark app running on macOS or Windows, and the plugin carries the same name, Spark.